**Decision guide: Intuit Accountant Suite or Intuit QuickBooks in Claude**

The Claude marketplace listing for the Intuit Accountant Suite plugin sorts readers into a few situations. These questions follow its guidance.

**Are you running a small business?**
If so, the listing sends you elsewhere. Its wording is: "Running a small business? Use Intuit QuickBooks instead." Intuit QuickBooks is the product it names for that case.

**Do you work on client books at a firm?**
Intuit Accountant Suite is the plugin that brings your client books and your firm permissions into Claude. Client books are the accounting records kept for a firm's clients, and firm permissions govern what each person at the firm may do.

**Is your work the kind the plugin covers?**
The listing names these bookkeeping tasks:
- categorizing transactions, which means assigning each one to an accounting category
- matching transactions
- reconciling accounts, which means checking that records agree with one another
- closing the books, the step that finalizes the records for a period

**Do you already have an Intuit Accountant Suite account?**
People who lack one are not shut out. The listing says they can create a free account to get started.

In short, a small-business owner is pointed to Intuit QuickBooks, while someone handling client books uses Intuit Accountant Suite, creating a free account first if they don't have one.